`JoinParam` carries the join settings in the minimal raw-recording flow of the Zoom plugin's `meeting-sdk/linux` skill. The bot sets `userType` to `SDK_UT_WITHOUT_LOGIN`, fills `withoutloginuserJoin` with the meeting number, a user name, the meeting password (`psw`) and the OBF token (`app_privilege_token`), then calls `Join` and compares the result with `SDKERR_SUCCESS`.

```cpp
JoinParam join_param;
join_param.userType = SDK_UT_WITHOUT_LOGIN;
auto& params = join_param.param.withoutloginuserJoin;
params.meetingNumber = meeting_number;
params.userName = "Recording Bot";
params.psw = meeting_password.c_str();
params.app_privilege_token = obf_token.c_str();

SDKError join_err = meeting_service->Join(join_param);
if (join_err != SDKERR_SUCCESS) {
    throw std::runtime_error("join_failed");
}
```